A game studio has an agent that reads fan forums and compares complaints with unreleased patch notes. For convenience, the developer copies the notes and a build-server password into the agent's working files and gives it the open internet.

Two risks meet in this setup. In Claude Managed Agents (beta), `unrestricted` networking means that anything in the cloud sandbox can leave it: files, tool outputs, and any credentials or secrets placed there. Content the agent reads, such as webpages and API responses, can also carry prompt injection, meaning embedded instructions that change what the agent does next. A forum post could steer an agent that is holding the password.

The studio can reduce the risk with `limited` networking and the forum hosts in `allowed_hosts`. If it must stay `unrestricted`, secrets and sensitive files belong outside the sandbox, and the agent should get only the credentials its task needs.